**One Zod schema for advertising, validating and typing tool arguments**

The JSON Schema shown to MCP clients, the validation applied before a handler executes, and the TypeScript types of the handler's arguments all come from a single definition in `@modelcontextprotocol/server`, v2 of the MCP TypeScript SDK. Developers add no type annotation to the handler. The definition is a Zod object schema: `z.strictObject({...})` when unknown arguments should be rejected, otherwise `z.object({...})`. It is given to the tool as `inputSchema`.

```typescript
const SearchInput = z.strictObject({
  query: z.string().min(2).max(200).describe("Text to match against user names and emails")
});
```